A guest in a Slack channel can ask Claude what the channel's notes say, or ask it to change them, and Claude can do either. Anything kept in those notes should therefore be regarded as something guests can see. Workspace notes are out of reach in the same situation: Claude neither reads nor saves them while the guest is there, and it has no memory beyond the channel's notes. This is how Claude Tag's **New** version behaves when **How should Claude work in channels with guests** is set to **Channel only**.